**Encryption key attachment on Claude Models on Google Cloud (Anthropic managed)**

*New to this. My Anthropic Terraform provider block uses Claude Models on Google Cloud (Anthropic managed). Where in the process do I attach an encryption key to my workspace?*

Part of the job happens in Terraform and part in the Claude Console. Begin by granting Anthropic access to the key. Next, apply the `anthropic_external_key` resource with the Anthropic Terraform provider. Then open the Claude Console, where you verify the key and attach it to the workspace.

This differs from the Claude API and Claude Platform on AWS, where you attach by setting `external_key_id` on an `anthropic_workspace`. The Console route applies because of the platform in your provider block, regardless of where the key is kept. After attachment, the key can't be detached or replaced.